**Q: Our plant has its own layout for quotes and 8Ds. Will the Word copies from Claude for Manufacturing follow it?**

The plugin's shared reply rules say a controlled document, such as a customer quote or an 8D, keeps the structure that the `onboarding` skill captured. `onboarding` is the setup skill that runs when you say "set us up". How the Word copy is built depends on the example it captured. Where that example is a `.docx` in the documents folder, the skill starts the Word copy from that file. Otherwise the skill uses a plain layout and keeps the "template not on file" flag that the document already carries.